A school district has two copies of a Claude Enterprise MCP tunnel stack: one applied to Kubernetes through Kustomize under a custom name, and one on a Docker Compose host. The administrator renewing the connect token wonders how the standard commands map to each.

These defaults hold unless a step states something else:

- Helm commands assume `values.yaml` and the name `mcp-tunnel`.
- Docker Compose commands run from the install's deployment directory.
- An install with another install name puts that name wherever `mcp-tunnel` appears, in every step and command, including on linked pages.
- Argo CD and `kubectl apply` installs, Kustomize included, use the Helm instructions wherever the tool has none of its own.

For the cluster, the administrator follows the Helm path and substitutes the custom name throughout. On the Compose host, she changes into the deployment directory before running anything.